**How to design a product dashboard**

According to the metrics-review skill in Anthropic's product-management plugin, a good dashboard answers "How is the product doing?" at a glance. The steps below follow the skill's seven design principles.

1. **Begin with the question rather than the data.** Work out which decisions the dashboard supports, then design backwards from them.
2. **Rank the information.** Make the most important metric the most visually prominent. The North Star metric goes at the top, L1 metrics (health indicators) come next, and L2 metrics (detailed diagnostics used to investigate L1 changes) are available on drill-down.
3. **Give every number context.** The skill calls a number without context meaningless. Always show the current value, the trend direction and a comparison, such as the previous period, a target or a benchmark.
4. **Cut the list.** Keep the 5-10 metrics that matter and move the rest to a detailed report. In the skill's words, "A dashboard with 50 metrics helps no one."
5. **Use one time period.** Daily and monthly metrics mixed on one dashboard create confusion, so all metrics should share the same period.
6. **Add color status.** Green marks a metric that is on track or improving, yellow marks one that needs attention or is flat, and red marks one that is off track or declining.
7. **Check that the team can act.** Every metric shown should be something the team can influence. A metric that the team cannot act on does not belong on the product dashboard.